At a weather-instrument company, Sven has a Rust program that gives AI applications access to sensor readings. Today it runs on the same laptop as the application that uses it. Next quarter, field teams will need to reach a copy on another machine, and he wonders whether that means a second library.

The official Model Context Protocol (MCP) Rust SDK covers both cases. A transport protocol is the way an MCP client, the connecting application, and an MCP server exchange messages. All official MCP SDKs support both local and remote transport protocols. That holds for TypeScript, Python, C#, Go, Rust, Ruby, Swift, Java, PHP and Kotlin, across all three tiers. Sven can keep the same SDK for the laptop setup and for the remote one, and he should consult rust.sdk.modelcontextprotocol.io for documentation, examples, and the protocol revisions it supports.